Hiro builds an internal assistant with the Agent SDK and routes approval questions to his own code. A colleague installs a third-party add-on that approves calls, and Hiro wonders whether his code will still be asked. Their sessions run with managed settings.

The add-on is a Claude Code mod that handles the `tool.check` event. Managed settings make the built-in guard load by default, as would a `managed-mcp.json` file or a Team or Enterprise `/login` as the session's credential. When a mod that isn't your organization's approves Claude's call, these outcomes then hold by default:

- A call that your `--permission-prompt-tool` or Agent SDK `canUseTool` callback would be asked about still goes to that tool or callback.
- A call that an ask rule would prompt for still prompts you.
- A call that a `PreToolUse` hook or `permissions.blockReadsOutsideWorkingDirectories` would prompt for still prompts you.

Hiro's `canUseTool` callback keeps receiving those calls.